Each tier of Anthropic's Cyber Verification Program includes the company's most capable models, according to its announcement of October 6, 2026. Anthropic named Claude Opus 5.5, Claude Sonnet 5.5 and Claude Mythos 5.1 among them. This applies to all three tiers that security teams can apply for: Defense Access, Red Team Access and Specialized Access.